The `binaries` list in an NVIDIA OpenShell network rule matches the program that opens a connection or any of its parent processes. In the anthropics/claude-quickstarts OpenShell demo for Claude Managed Agents, the list names `/usr/local/bin/ant`, the worker, and the worker starts the agent's shell. The shell can therefore reach the same six API routes as the worker, and listing that binary does not separate the two. What limits the agent is the route list, which is why its request for `/v1/models` gets a 403.